The data controls API, a beta part of the Claude API, sets Cloud Storage buckets and optional Cloud KMS keys for Enterprise Frontier Safeguards (EFS, beta) on Google Cloud's Agent Platform. A customer needs all of the following before using it that way:

- A Claude Console organization that no cloud provider manages.
- Proof of ownership for each project that sends requests, holds a key, or holds a bucket.
- Approval from Anthropic to set keys and buckets.

How to satisfy each item is covered in the setup guide that the Anthropic account team supplies.